In the Claude Managed Agents API, `agents.update` cannot remove a `multiagent` block once an agent has one, according to Anthropic's Deal Desk workshop. The workshop handles this limit by building its coordinator agent anew at v1 each time provisioning runs. Everything else keeps its existing ID on a re-run, so no duplicates appear. This behavior belongs to the workshop's idempotent `setup.sh` script.